The error text "Claude Code not found" in a Python Agent SDK application points to a Claude Code CLI that is missing or could not be located. It is the default `message` of `CLINotFoundError`, whose constructor also takes `cli_path` (default `None`) for the path of the CLI that wasn't found. Since its parent class is `CLIConnectionError`, a handler for connection failures catches it too.

```python
try:
    async for message in query(prompt="Create a Python web server"):
        print(message)
except CLINotFoundError as error:
    print(error)
```